**The `zoomapp:inmeeting` scope**

`zoomapp:inmeeting` is the scope that the Zoom plugin's Hello World Zoom App quick start adds during Marketplace configuration. The developer opens the app in the Zoom Marketplace (marketplace.zoom.us), goes to the Scopes tab and adds it there. It is the third of four configuration items, coming after App Credentials and the Feature tab and before the local test in the Zoom client.